An HR manager comparing health plans for her company keeps seeing a carrier she has never heard of and wants to know where it came from and what employees would pay at the doctor. The carrier is Curative, founded in 2020 by Fred Turner (CEO), Isaac Turner (CTO) and Tami Wilson-Ciranna (President).

Curative began as a lab startup. By its own internal estimates it ended up processing 10% of all US COVID-19 tests, which put it in contact with nearly every insurer in the country. It launched its health plan in 2022 and sells that insurance to employers.

On cost, Anthropic's November 10, 2026 article about Curative gives the terms as $0 copays and $0 deductibles. Two conditions apply: the care must be in-network, and the member must first complete what Curative calls a Baseline Visit.